**The transparency log persists without verification or enrollment**

The Access Transparency transparency log (beta) is maintained by Anthropic whether or not anyone verifies it, so verification is optional. An auditor can verify a sample of events you hand over, given an API key with the Activity Feed scope. If your organization stops using Access Transparency, nothing is deleted, and the log remains readable and verifiable through the same endpoints. Enabling the feature again continues that same log, with consistency proofs spanning the gap.